`doc-note` is a short callout block in the html-plan plugin (GitHub repository anthropics/claude-plugins-community), which writes a plan as an HTML page of claims. Each claim has an exhibit, such as a mockup, schema or code slice, and a `doc-note` goes under that exhibit to flag a risk the reader should weigh. Its `tone` is one of `info`, `warn`, `risk`, `ok` or `idea`. The skill's blocks reference gives this form:

```html
<doc-note tone="info|warn|risk|ok|idea"><strong>Risk</strong> One or two sentences.</doc-note>
```